**Will I be parsing Claude's arguments myself?**

*We can build this service in Go, Java or C#. For the tool runner, in which of those do the tool arguments arrive already typed?*

Go and Java. The tool runner is the beta helper in the Claude SDKs that calls your code when Claude uses a tool. A Go handler receives its declared input struct, so fields are read directly, and a Java function receives a parsed instance of its input class. In the standard C# pattern, the `Run` delegate fetches each argument by its key from `toolUse.Input` and converts it.

```go
// Go: field on the input struct
fmt.Sprintf("%d", input.A+input.B)
```

```java
// Java: field on the input class instance
weatherService.currentWeather(input.location, input.unit)
```

```csharp
// C#: lookup by key
var a = toolUse.Input["a"].GetDouble();
```